**The `cma-server-db` and `cma-server-keys` Secrets at uninstall**

`cma-server-db` and `cma-server-keys` are the Kubernetes Secrets that hold what you need to use an outside database again after uninstalling self-hosted Claude Managed Agents. Before the uninstall deletes them, copy the database's password, the encryption key, and any earlier keys in `CMA_STORE__CREDENTIALS_ENCRYPTION_KEYS_RETIRING`. If your server values file has `earlierNames: true`, these Secrets go by their earlier object names instead.